**How do I find out when an admin let Claude reach new websites for a plugin?**

Filter the Claude Compliance API feed (`GET /v1/compliance/activities`) for `claude_plugin_listed_web_request_sites_accepted`. That activity records that an admin accepted the new sites in a plugin version for the organization, so Claude can reach them.

`opened_site_count` is a number giving how many sites the change opened for the organization. The target is identified by `marketplace_id`, `plugin_id` (the plugin whose new sites were accepted) and `plugin_version_id` (the version whose sites were accepted). An optional `previous_plugin_version_id` names the version whose sites the organization had accepted before this change; it is unset when there was no such version.